Refusal fallback, on the Claude API, is an optional arrangement in which a request that one model refuses is tried again on a second model named by the developer. It is never active unless the code asks for it, and a refused request with no fallback configured simply stops there. For Claude Fable 5.2 (`claude-fable-5-2`), the model to name as the fallback is `claude-opus-4-8`. The server-side form is a beta feature, sent on the beta messages call with the header `server-side-fallback-2026-07-01`.